**The account email check in Claude Code 2.1.334**

Claude Code's account email check gained two extensions in version 2.1.334, released December 1, 2026. It began refusing your git email as a client's identity as well, and it started running in setups that use an API key, Bedrock or Google Cloud's Agent Platform. The check can be switched off: disabling the Privacy plugin stops it.